**I'd like to log which model said no and which one picked up. Where does that show in a Claude API response when fallbacks are on?**

Look in `response.content`. With server-side refusal fallbacks (the opt-in beta `server-side-fallback-2026-07-01`, used with `claude-fable-5-2`, which re-runs a declined request on another model), the content holds one block of type `"fallback"` for each model that ran and declined in that turn. These blocks mark the switch points.

In the Python SDK, `block.from_.model` is the model that declined and `block.to.model` is the one that continued. Keep the trailing underscore on `from_`:

```python
for block in response.content:
    if block.type == "fallback":
        print(f"{block.from_.model} declined; {block.to.model} continued")
```

Sticky turns carry no such block.